Fourthwall's plugin for Claude, used for making and ordering custom merch, lists a family of checkout tools on its marketplace page. The base name is `checkout_session`. Ten more tools extend that name with a suffix: `checkout_session_add_product`, `checkout_session_blanks`, `checkout_session_checkout`, `checkout_session_colors_save`, `checkout_session_detail_previews`, `checkout_session_editor_init`, `checkout_session_editor_save`, `checkout_session_payment_status`, `checkout_session_retry` and `checkout_session_status`.